A museum's collections team wants its cataloguing agent to query their in-house loan ledger. The developer searches the options of the `ant` CLI worker for a place to plug in the ledger function and finds none.

No such option exists. For Claude Managed Agents (beta) self-hosted sandboxes, the `ant` CLI worker cannot register the implementation of a custom tool, which is a tool your own code runs. Among prebuilt workers, only the SDK worker serves custom tools. It is named `EnvironmentWorker` and ships in three SDKs: Python, TypeScript and Go.

The team should pick one of those languages and pass the ledger function to the worker's `tools` factory (`ToolsFunc` in Go). In Python the class is imported like this:

```python
from anthropic.lib.environments import EnvironmentWorker
```